**Tool and MCP invocation events in Claude Cowork**

Tool and MCP (Model Context Protocol) invocation events cover every tool call Claude makes during a Cowork session, as part of OpenTelemetry monitoring on Team and Enterprise plans. Each includes the tool name, success or failure, and execution time. When content capture, set with the `otlpContentCapture` device policy, includes tool details, the events also carry the tool's parameters and the error message when a tool fails. For MCP tools, those parameters include the MCP server and tool names.